Zero, one or two approvals: that is what the `review-crew / people` check requires, depending on risk. High risk needs two people, medium risk or any test-proven finding needs one, and a low risk change with nothing proven needs none. GitHub's built-in required approval count cannot do this, being one fixed number per branch that workflows cannot adjust for individual pull requests, so it is set to 0, or kept at 1 where every change should have a human approver. This is how enforce mode works in the pull request review crew, `pr-review-crew` in anthropics/claude-quickstarts.